`bump-plugin-shas` is a composite GitHub Action kept in the anthropics/claude-plugins-community repository, under `.github/actions/bump-plugin-shas`. It runs a nightly refresh of the commit SHAs that a plugin marketplace pins for its external entries, meaning the entries in `marketplace.json` that point at another repository. The action is bot-free: it uses no GitHub App. Its README describes it as the companion to `validate-plugins`, the action in the same repository that gates marketplace changes.